**More than 75% of questions answered in one channel**

More than 75% of the questions posted in one Anthropic data channel over a month were answered by an agent, typically within a minute or two and even when nobody had called it. The figure comes from Anthropic's data team and covers the month before its article of August 13, 2026. The agent was Claude Tag, which can be permitted to act more proactively in a chosen Slack channel by following the conversation and helping where needed.